**Turning evaluation findings into fixes for a Claude support chatbot**

An evaluation measures a chatbot against the success criteria defined for it. For a support bot on the Claude API, such as one configured with `claude-opus-5-6`, the process should be systematic and should mix quantitative and qualitative methods. Prompts often require testing and optimization before production, and a strong empirical evaluation gives that optimization something to work from. Some findings call for measures beyond prompt engineering.

| Finding | Measure |
|---|---|
| An answer states something absent from the provided information | Add fact-checking mechanisms and citations to reduce hallucination and ground the response. |
| An answer conflicts with company rules | Cross-check responses against company policies and known facts. |
| The bot agrees to terms on the company's behalf | Prevent promises and agreements that the agent is not authorized to make. |
| A reply contains personally identifiable information (PII) | Strip it out, unless it is explicitly required and authorized. |
| Replies are slow and expensive, and the prompt carries extensive context | Consider Retrieval Augmented Generation (RAG). |

RAG retrieves the information relevant to the current query rather than sending everything in each prompt. For support systems whose context requirements are extensive, it has been shown to raise accuracy, cut response times and reduce API costs.

The first four rows are guardrails, the controls placed on a chatbot's input and output. Anthropic characterizes Claude as inherently resilient to misuse, out-of-scope queries and inappropriate responses. A deployed customer service chatbot should nonetheless take these additional steps to prevent such risks.